`stream: true` changes what the beta tool runner yields in the Anthropic TypeScript SDK. With it, iterating the result of `anthropic.beta.messages.toolRunner()` produces `BetaMessageStream` objects. Read each stream's events with a nested `for await`, and get its message from `finalMessage()`. Here `anthropic` is the client and `weatherTool` is a runnable tool.

```ts
const runner = anthropic.beta.messages.toolRunner({
  model: 'claude-sonnet-5-6',
  max_tokens: 1000,
  messages: [{ role: 'user', content: 'What is the weather in San Francisco?' }],
  tools: [weatherTool],
  stream: true,
});

for await (const messageStream of runner) {
  for await (const event of messageStream) {
    console.log('event:', event);
  }
  console.log('message:', await messageStream.finalMessage());
}
```